**What has to be true for our airline's Claude support chat to qualify as non-promptable? Passengers type whatever question they have.**

Questions in passengers' own words are compatible with a non-promptable classification on Claude Platform, provided the output is limited. For the typical airline support assistant, limited output involves three conditions. Answers are drawn only from the airline's flight data, its policies, and the passenger's bookings. Each answer is checked against those sources before it is displayed. Other requests are declined. A passenger asking about the policy for changing a booked flight gets a checked answer, while one asking for a poem is turned down. An assistant that works differently should be classified by what its end customers can actually do.